A new AWS account is about to start serving Claude traffic for a construction-bid estimator sold to contractors. The code already names the contractor in each Amazon Bedrock request, and the engineer asks whether anything has to happen outside the code.

One step comes first. The contractor's identifier is a user profile ID, which attributes a request to an end customer. Each AWS account that sends these IDs to Bedrock must be linked to the Anthropic organization that creates the user profiles. How the link starts depends on the account:

- If Enterprise Frontier Safeguards or zero data retention (ZDR) is wanted for it, always start from AWS. The Anthropic account team explains how.
- Otherwise, link it from the Verification Portal, then tell the account team which accounts were linked.

The engineer can't unlink an account alone afterward, so the organization should be confirmed beforehand.